Self-hosted Claude Managed Agents is an access-gated offering, and your Anthropic account team handles requests for it, including requests for the release archive download. The archive contains two Helm charts, `cma-server` and `cma-sandboxes`, which deploy the stack on a Kubernetes cluster. After downloading the archive, extract it and change into its top directory, because every command of the Kubernetes install is run from there.